**If the Access Transparency log can't give me a valid consistency proof for a checkpoint I saved, I assume that's just a bad request on my side and I should log it and move on?**

That assumption is wrong when the checkpoint is one the log signed for you. If your organization's transparency log (beta, read through the Compliance API) can no longer demonstrate that it extends such a checkpoint, classify the outcome as a verification failure. Do not file it as a usage error.

The log is append-only, and each signed checkpoint commits to every entry so far. The log is therefore supposed to keep containing everything your checkpoint covered, unchanged and in the same order.